**The validate URL wants an `{external_key_id}`. Where do I get that from a webhook event?**

Take `data.id`. In `external_key.failed` and `external_key.recovered`, the organization webhook events (beta, Claude API) about customer-managed encryption keys, that field holds the key's ID and starts with `ekey_`. Don't use the top-level `id`, the `whe_` value, which belongs to the event itself.

For an event whose `data.id` is `ekey_011CZkZFr7KpXc4nMgSvQh3w`, the request is:

```
POST /v1/organizations/external_keys/ekey_011CZkZFr7KpXc4nMgSvQh3w/validate
```

Return `2xx` for the event first, then make this call. Do it for both event types, the recovery as well as the failure. Authenticate with an Admin API key or an access token that has the `org:admin` scope.